**The chargeback total is 100 times too high**

A logistics company bills its Claude Enterprise costs back to each department through a home-built finance tool. The first test run shows a line of $41,280, and the finance lead says the real figure should be in the hundreds.

The tool copied an amount straight from the Claude Enterprise Analytics API. That API returns currency amounts as decimal strings in cents, so `"41280.000000"` represents $412.80 USD. To get dollars, parse the string as a decimal and divide by 100. In Python:

```python
from decimal import Decimal

dollars = Decimal("41280.000000") / 100  # 412.80 USD
```

Use a decimal type, as shown, in preference to `float`. Binary floating-point parsing should be avoided for values that might exceed several million dollars, so a finance tool that may handle large totals should stay with decimals throughout.